**Q: To check uninstall cleanup in a Zoom Marketplace app, I can just fake the uninstall webhook and confirm the record is gone, right?**

Yes, that is how the Marketplace Publishing & ISV Guide in the Zoom plugin does it. The plugin is partner-built and sits in Anthropic's knowledge-work-plugins GitHub repository. The guide calls an uninstall a deauthorization. Its pre-submission test simulates an `app_deauthorized` webhook carrying a test `account_id`, looks up that account's installation, and asserts that the lookup returns null, which confirms the installation was deleted.

```javascript
async function testDeauthorization() {
  // Simulate deauth webhook
  await simulateWebhook('app_deauthorized', {
    account_id: testAccountId
  });
  
  // Verify cleanup
  const installation = await getInstallation(testAccountId);
  console.assert(installation === null, 'Installation should be deleted');
}
```